**`passthrough` or `application`: which do I pick for a customer's profile, given that our business is reselling the API?**

Pick `passthrough`. Those are the two types of user profile on Claude Platform, and an organization that resells API access adds this field to the request that creates the customer's profile for Linked billing, the beta feature that bills Claude API requests to the customer's own organization:

```json
"access_type": "passthrough"
```

Send it explicitly, alongside the other fields of the create request. A request that leaves `access_type` out creates an `application` profile, so a reseller who forgets the field gets the other type.